Three different `POST` routes under `/v1/agents` on Claude Platform on AWS map to three different IAM actions. Posting to `/v1/agents` requires `CreateAgent`, posting to `/v1/agents/{id}` requires `UpdateAgent`, and posting to `/v1/agents/{id}/archive` requires `ArchiveAgent`. On the read side, `GET /v1/agents` is authorized by `ListAgents`. Fetching one agent at `GET /v1/agents/{id}` or its versions at `GET /v1/agents/{id}/versions` is authorized by `GetAgent`.